**Q: I'm new to the Claude API and assumed any model lets me switch thinking off. Why does my `disabled` setting come back as an error?**

Some Claude models have thinking always on, and those have no off switch. Sending `thinking: {"type": "disabled"}` to one of them produces a 400 `invalid_request_error`:

```text
"thinking.type.disabled" is not supported for this model. Use "thinking.type.adaptive" and to minimize thinking, set "output_config.effort" to "low".
```

Drop the `thinking` field from the request entirely. Without it, an always-on model runs with adaptive thinking. In the C# and Go SDKs, the field to leave out is capitalized as `Thinking`. If you wanted as little thinking as possible, follow the message's hint and set `output_config.effort` to `low`.